A developer knows that his Windows video app creates an object for each remote participant and never frees it. His question is practical: where should those objects be kept so they can be found again when a participant's video is dropped?

The Zoom plugin's Windows Video SDK guide, in Anthropic's knowledge-work-plugins repository, fixes this `RemoteVideoHandler` leak in the C++/CLI wrapper with an `m_remoteHandlers` map keyed by user ID. `SubscribeToUserVideo` stores each new handler in the map. `UnsubscribeFromUserVideo` looks the handler up, passes it to `videoPipe->unSubscribe(handler)`, deletes it and removes the entry.

```cpp
// ZoomSDKManager.h
private:
    std::map<String^, RemoteVideoHandler*> m_remoteHandlers;

// In SubscribeToUserVideo
RemoteVideoHandler* remoteHandler = new RemoteVideoHandler(this, userId);
m_remoteHandlers[userId] = remoteHandler;  // Store for later cleanup

// In UnsubscribeFromUserVideo
if (m_remoteHandlers.ContainsKey(userId)) {
    RemoteVideoHandler* handler = m_remoteHandlers[userId];
    videoPipe->unSubscribe(handler);  // Pass actual handler
    delete handler;
    m_remoteHandlers.Remove(userId);
}
```